Eight numbered parts make up the Confidential Information Memorandum outline used for sell-side deals in Anthropic's Investment Banking plugin. The largest page range, 5-8 pages, goes to VII. Financial Overview. Three parts get 3-5 pages each: II. Company Overview, III. Industry Overview and V. Customers & Sales. Three more get 2-3 pages each: I. Executive Summary, IV. Growth Opportunities and VI. Operations. VIII. Appendix closes the document. The outline is the standard table of contents in the plugin's cim-builder skill.